A first-time investigator testing an implanted device asks who, besides his own team, should be watching for harm to participants. Section 10.1.6, "Safety Oversight", of the FDA/NIH clinical protocol template says that appropriate safety oversight should be used for each trial. The template belongs to the clinical-trial-protocol skill in Anthropic's anthropics/healthcare GitHub repository.

It names four forms this oversight could include, alone or in combination: a Safety Monitoring Committee (SMC), a Data Safety Monitoring Board (DSMB), a Safety Assessment Committee, and/or an Independent Safety Monitor (ISM). The template gives its reason for looking beyond the study team: independent oversight is an important component to ensure human subjects' protection and data integrity, and it should be considered for each study. The investigator picks the form or forms appropriate to his trial and identifies them in the protocol.